`[McpServerToolType]` marks a class that holds tools in the C# Model Context Protocol (MCP) SDK, and `[McpServerTool, Description("...")]` marks each method in it that is a tool. Tools are functions that the LLM can call, with user approval. The weather quickstart puts them in `public static class WeatherTools`, in a file that imports `ModelContextProtocol.Server` and `System.ComponentModel`.

```csharp
using ModelContextProtocol.Server;
using System.ComponentModel;

[McpServerToolType]
public static class WeatherTools
{
    [McpServerTool, Description("Get weather alerts for a US state code.")]
    public static async Task<string> GetAlerts(
        HttpClient client,
        [Description("The US state code to get alerts for.")] string state)
    {
        // ...
    }
}
```